Network settings are a tempting place to look when code in a `limited` cloud sandbox has a Claude API call refused with a restriction message, but neither setting is the answer. Listing more hostnames in `allowed_hosts` fails because the rejection originates at the Claude API. Choosing `unrestricted` networking must be avoided: under it, whatever the sandbox holds can get out. The remaining fix in the Claude Managed Agents beta (`managed-agents-2026-04-01`) is to move the call out of the sandbox.